A solo developer maintains a study app in which students photograph dense textbook diagrams and ask about them. Claude Fable 5.1 sometimes misses small labels. The developer would like the model to look closer but has no time to operate a container stocked with image libraries for such a small app.

A lighter option exists. The full vision benefit of Claude Fable 5.1 comes from running it as an agent with a container that holds the raw images and libraries such as PIL and OpenCV, but when that is too much overhead, an image-cropping tool alone also helps. The tool returns a chosen region of the image, cropped and enlarged, so that the model can examine specific details in more depth. A working definition is in the crop tool recipe at https://platform.claude.com/cookbook/multimodal-crop-tool.